The **Add key** dialog box on claude.ai opens with your earlier details when you return to it after a failed attempt to add a customer-managed encryption key (CMEK). A retry takes four steps:

1. Click **Add key** again.
2. Select the checkbox.
3. Click **Continue**.
4. Click **Add**.

The earlier failure meant that the check on the key failed, so find its cause in AWS KMS, Google Cloud KMS, or Azure Key Vault.